**Q: My launcher process starts `claude -p` and then drops its end of stdin. I expected a crash, but the run finished with only a warning. Is that intended?**

Yes, that is how Claude Code handles unreadable stdin in non-interactive mode. If it can't read stdin, for example because the process that started it disconnected its end, Claude Code prints a warning to stderr and carries on using the prompt given on the command line.

If your prompt relies on piped data, check stderr for that warning, since the run proceeds with the command-line prompt. Oversized input is treated differently: piping in more than the 10MB stdin cap makes Claude Code exit with an error and a non-zero status.